Mei leads a design-systems team that installs Claude Code through Homebrew on Macs and WinGet on Windows. People forget to upgrade, so she posts a weekly reminder in chat.

Claude Code can run the upgrade command itself for those two package managers once this variable is set:

```text
CLAUDE_CODE_PACKAGE_MANAGER_AUTO_UPDATE=1
```

When a new version is available, Claude Code then performs the Homebrew or WinGet upgrade in the background and shows a restart prompt if it succeeds. Only the Claude Code package is upgraded; other installed software is left alone.

Two limits apply. On WinGet, Windows locks the executable, so the upgrade may fail while Claude Code is running, and Claude Code displays the manual command instead. Installations from apt, dnf, and apk still need manual upgrades, since those commands require elevated privileges.